**I want Claude to call functions in my app, maybe do arithmetic or hit a database. Which cookbook notebooks should I open?**

Look at the Tool Use and Integration category of the Claude Cookbooks (anthropics/claude-cookbooks on GitHub). It teaches how to integrate Claude with external tools and functions to extend its capabilities, and it lists three notebooks:

- Customer service agent: `tool_use/customer_service_agent.ipynb`
- Calculator integration: `tool_use/calculator_tool.ipynb`
- SQL queries: `misc/how_to_make_sql_queries.ipynb`

The calculator notebook matches your arithmetic case and the SQL notebook your database case. Be aware that the SQL queries notebook is in the `misc` folder, while the other two are in `tool_use`.